**So every result in a Claude batch has a model reply in it, yeah? I was planning to just grab the message from each one.**

That plan would miss some cases. In the Claude API's Message Batches, the processing result for a request is called a `MessageBatchResult`, and what it contains depends on what happened to that request:

- If processing was successful, it contains a Message output.
- If processing failed, it contains an error response.
- If processing was not attempted, it contains the reason why, such as cancellation or expiration.

Check which kind of `MessageBatchResult` you have before reading a Message from it, since a Message output comes with successful processing.